**At which version does each old habit end?**

Sending `budget_tokens` earns a 400 error from the Claude API once the model is Claude 4.7 or later. Writing your own text into the last assistant turn, known as prefilling, loses support one version sooner: it ends with Claude 4.6 models and is likewise unavailable on Claude Mythos Preview. The switch from extended thinking to adaptive thinking, with effort setting how deeply Claude thinks, also begins at Claude 4.6. An upgrade that jumps from an earlier generation straight to Claude 4.7 crosses both thresholds.